**I'm new to using AI for case research, and my worry is getting a quote I can't trace. I understand that the Midpage plugin links its quotations back to where they came from. Do I have that right?**

You do. According to its Claude marketplace listing, the Midpage Legal Research plugin lets Claude retrieve supporting quotations together with links to their origin, so a quoted passage comes with a path back to the material it was taken from. Quotation retrieval is one of three related abilities that the listing groups together. The other two are analyzing case law and examining reasoning. The plugin works with US legal materials and requires a Midpage account.